A developer at a bike-rental company runs an MCP tunnel on a VM so Claude can reach the fleet-tracking MCP server. The stack came up fine on install day. After rebooting the host and opening a new SSH session, she finds that her shell no longer holds the tunnel token she exported earlier.

MCP tunnels on Claude Platform are in research preview. In the Docker Compose deployment, the compose file takes `TUNNEL_TOKEN` from the host environment and defines no default for it. The export therefore has to be repeated in each fresh shell and after every reboot. With programmatic access, where the setup component wrote the token to disk, she runs this from `mcp-tunnel/`:

```bash
export TUNNEL_TOKEN=$(sudo cat data/tunnel-token)
docker compose up -d
```

In the manual flow, she would export the token copied from the Claude Console instead.